A sales analytics app lets managers upload figures and ask questions, and Claude runs code to compute the answers. The app was built on Claude Opus 4.1, and its developer is listing what to touch before switching to Claude Opus 5.6. One entry in the tools list has the type `code_execution_20250522`.

That entry is an earlier version of the code execution tool. For Messages API code moving from Claude Opus 4.1 to Claude Opus 5.6, Anthropic suggests considering an upgrade to `code_execution_20260521`. The version identifier changes from `code_execution_20250522` to `code_execution_20260521`.

This is a recommendation, which sets it apart from the text editor tool: Claude Opus 5.6 accepts only the `text_editor_20250728` version of that one. The developer can list the code execution upgrade as an item to evaluate, and the text editor update, if the app uses that tool, as required.